**Routing incoming Zoom events to the right function**

To send each Zoom event to the code that cares about it, a message is parsed as JSON and its `event.event` name is used as a lookup key. If a function was registered under that name, it receives `event.payload` only, not the full message. If none was, the message is dropped without action:

```javascript
const handler = this.handlers.get(event.event);
if (handler) {
  handler(event.payload);
}
```

Registration happens through `client.on(eventName, handler)`, which writes into a `Map`. This dispatch design belongs to `ZoomWebSocketClient`, the complete example in the partner-built Zoom plugin in Anthropic's knowledge-work-plugins repository.